# The host sandbox in Claude Desktop SSH remote sessions

In an SSH remote session, Claude Desktop connects to a host and Claude Code runs there. Claude Code can be required to run inside a sandbox on that host. Two settings create the requirement. One is `sshHostSandboxUnavailable` with the value `refuse` in the organization's configuration. The other is `sandbox.failIfUnavailable`, which can sit in any of four places: Claude Code settings on the host, server-managed settings, a gateway's `code` settings, or the output of a policy helper.

When the requirement is in force and the host has no usable sandbox, Claude Code exits during startup with the error "A required sandbox isn't available". The card's details give the reason. On a Linux host, `dependencies are missing` calls for checking the host first, installing the sandbox dependencies, and then having the user send a message in the session. A Windows host can't be repaired this way, since Claude Code reports no sandbox on Windows, so the user needs a macOS or Linux host.

The details may include the hint `Set sandbox.failIfUnavailable=false to allow unsandboxed execution`. Administrators should not act on it, because it turns the requirement off.

A sandbox that does run has a visible effect on Git. On a Linux host where the organization's policy sandbox runs, a session opened in a subfolder of a repository sees Git commands fail with a message like this one:

```text
Unable to create '<path>/.git/index.lock': Read-only file system
```

A new session started at the top of the repository resolves it. Two other cases are separate from this one: an `allowedWorkspaceFolders` entry whose `mode` is `ro`, and a message containing `unable to unlink old`.